**When the ERP holds no production work orders**

Matching MES (manufacturing execution system) rows against an ERP with no production work orders in it would mark every row as unmatched. Claude for Manufacturing avoids that report. If the plant's ERP scope describes production work orders as **MES only**, the MES export becomes the place where work order identity comes from, and this is mentioned a single time. The handling is specified in the connector-pull step of the data-consolidate skill.